**Claude Code: in scope for Access Transparency?**

Yes, when Claude Code is using an API key. Its API traffic is then covered as Claude API traffic. With Access Transparency enabled, a human view of that prompt and response content by Anthropic personnel generates an `anthropic_access` event, just as it would for calls your own code makes to `api.anthropic.com`.

You read those events from the Compliance API Activity Feed, filtering with `activity_types[]=anthropic_access`. Note the condition when you check your team's setup: the covered surface is specifically Claude Code using an API key.